The puzzle booklets for an escape-room chain come back from an agent almost right, and the developer reruns the job by hand with a list of fixes every time. Claude Managed Agents (beta) automates that cycle through outcomes. An outcome tells a session what the end result should look like and how to measure its quality. The agent produces an artifact, a grader that the harness provisions automatically scores it against a rubric, and the grader's feedback returns to the agent for the next iteration.

```json
{
  "type": "user.define_outcome",
  "description": "Write a puzzle booklet for the lighthouse room",
  "rubric": { "type": "text", "content": "- Every puzzle has three hints and a solution" },
  "max_iterations": 4
}
```

The `max_iterations` field is optional. Leaving it out gives the default of 3, and the highest value allowed is 20.